**Accepting only tokens meant for this server (C# MCP SDK)**

The address that clients use to reach a Model Context Protocol (MCP) server, for example `http://localhost:3000/mcp`, can also be the audience of their access tokens. A C# server using ASP.NET Core's `AddJwtBearer` enforces this by assigning that URL to `ValidAudience` and setting `IgnoreTrailingSlashWhenValidatingAudience` to `false`. Alongside it, the configuration below limits algorithms through `ValidAlgorithms`, sets `NameClaimType`, switches off inbound claim mapping, and applies a five-second backchannel timeout.

```csharp
.AddJwtBearer(options =>
{
    options.MapInboundClaims = false;
    options.BackchannelTimeout = TimeSpan.FromSeconds(5);
    options.TokenValidationParameters = new TokenValidationParameters
    {
        ValidAudience = "http://localhost:3000/mcp",
        IgnoreTrailingSlashWhenValidatingAudience = false,
        ValidAlgorithms = [SecurityAlgorithms.RsaSha256],
        NameClaimType = "sub",
    };
})
```